**When a Claude Managed Agents session that used skills is done, does its transcript vanish by itself? And what's the "ZDR" status I see mentioned?**

The transcript stays. Sessions in Claude Managed Agents (beta) are stateful resources, and a session's transcript persists until you delete it. Removing it is a step you take yourself.

ZDR stands for zero data retention. Skills in Claude Managed Agents, the filesystem-based resources that give an agent domain-specific expertise, are not eligible for ZDR. There is a single exception to that rule: self-hosted Managed Agents under Legacy ZDR. Outside that case, treat skills in Managed Agents as not ZDR-eligible.